At 1,619 words, one file holds the core content on how Claude Code plugins are structured. Nine topics appear in it: an overview of directory structure, the fields of the plugin.json manifest, patterns for organizing components, how to use `${CLAUDE_PLUGIN_ROOT}`, conventions for naming files, the auto-discovery mechanism, best practices, common patterns and troubleshooting. This file is the SKILL.md of plugin-dev's plugin-structure skill.